An answer about the facts of a matter can report what it found and can also report what it omitted. One Claude Marketplace listing claims both for its plugin. It states that each answer is drawn from the user's documents and carries a citation, and that the answer covers what was left out and why. The plugin described this way is Mary, which is used directly from Claude.